Business users who want trusted answers get them through deterministic and verifiable queries, with decision-ready insights grounded in their company's semantic and context layer. That is how Anthropic's September 23, 2026 article on Claude Marketplace characterized the agentic analytics platform from ThoughtSpot. According to the company's SVP Product Management, Francois Lopitaux, the platform runs on Claude.